**Q: Beginner here. Walk me through the sequence when the file is still arriving after the click returns?**

Expect two results. Say Claude, using the browser use tool (`browser_toolset_20260801`) on the Claude API, clicks "Download price list (CSV)", element `ref_8`. Your result for that click includes a `browser_state` block (the tab and side-effect report) whose `state_changes` has `download_started`, the ID `"dl-1"`, and the file's final URL after redirects.

Next Claude calls `screenshot`, and the transfer ends during it. That result's `content` has three parts: the image, a text block such as `Screenshot captured.`, and a `browser_state` block with the full `tabs` list and this entry in `state_changes`, reusing the ID:

```json
{
  "type": "download_completed",
  "download_id": "dl-1",
  "url": "https://example.com/pricing/price-list.csv"
}
```